**Q: Our Claude Code sessions go through a Claude apps gateway. I assumed the timer for "request sent, no headers back" was always on. Is it?**

Not in your setup. That timer is Claude Code's first-byte deadline, which aborts a request when no response headers arrive after it is sent. In a Claude apps gateway session it is opt-in, and setting `CLAUDE_STREAM_FIRST_BYTE_TIMEOUT_MS` is what turns it on. The same variable sets the deadline's length.

On other connections where the deadline runs, such as the direct Anthropic API, leaving that variable unset has a consequence: the streaming watchdog variables `CLAUDE_STREAM_IDLE_TIMEOUT_MS` and `CLAUDE_BYTE_STREAM_IDLE_TIMEOUT_MS` then change the first-byte deadline too. Set `CLAUDE_STREAM_FIRST_BYTE_TIMEOUT_MS` yourself when you want to choose the deadline directly.